A data analyst at a bike-share operator has a script that guesses what kind of data came back from the server by checking whether the text begins with a bracket or a brace. The trick breaks when a plain maintenance note happens to start with one.

The data comes from Model Context Protocol (MCP) resources, which an MCP server exposes for direct inclusion in prompts to Claude. Resources can return different types of content, and guessing is unnecessary because the resource arrives with a MIME type, a label for its content format. The MCP client should use `resource.mimeType` as the hint for choosing the parsing strategy. In a Python client, the check looks like this:

```python
if resource.mimeType == "application/json":
    return json.loads(resource.text)

return resource.text
```

The label decides the handling, whatever character the note starts with.